**Confused about auth. Once we adopt user profiles on Google-managed Claude, which credentials go on our inference calls?**

Keep using your Google Cloud credentials for those. On Claude Models on Google Cloud (Google managed), user profiles involve two sets of credentials with separate jobs.

The profiles themselves live in an Anthropic organization on another platform, usually the Claude API. That organization's credentials are for managing user profiles and nothing else. The requests you send to Claude continue to authenticate with the cloud platform's own credentials.

Amazon Bedrock and Microsoft Foundry follow the same split: an Anthropic organization elsewhere manages the profiles, and the cloud platform's credentials authenticate the calls to Claude.